An error Claude caused and an error that was already in the workbook look identical, so assuming an error is inherited is not enough. The proof is to open the original file with `data_only=True` and inspect the cell. Otherwise no file goes out while `recalc.py`, the recalculation script, returns `errors_found`, with a single exception: correct formulas that report `#NAME?` because they rely on a `not_computed` formula, one LibreOffice could not evaluate. This is the zero-formula-errors requirement of the xlsx skill in Anthropic's anthropics/skills repository.